**Q: My system prompt says never to edit the `vendor/` folder, but the workflow's agents get prompts that the main agent writes. Can I confirm that they were told? This is Claude Managed Agents.**

You can both require it and check it. In a Managed Agents (beta) dynamic workflow, the multi-phase run that your agent plans, put the pass-along instruction next to the rule in the agent's system prompt:

```text
Never edit files in vendor/. State this to every agent word for word.
```

After a run, ask the agent to print the workflow and search it for the rule's words, such as "Never edit files in vendor/". The printing is a paid turn, and it yields the agent's copy of the workflow, not a record.